**Questions and answers: data handling for Claude's web fetch tool**

*What does the tool do with the pages it retrieves?*
Web fetch gets the content of a specified webpage or PDF for Claude, and that fetched content is returned in the API response. In a streamed Messages API reply, it arrives in a `web_fetch_tool_result` block after a pause while the fetch runs.

*Is web fetch eligible for zero data retention?*
Yes. Its status for zero data retention (ZDR) is eligible, though restrictions apply to Covered Models. The tool version matters too: from `web_fetch_20260209` onward, versions use dynamic filtering, in which Claude runs code to filter fetched content, and so they fall outside Legacy ZDR and EFS ZDR eligibility by default.

*Does ZDR eligibility imply HIPAA eligibility?*
No. The two statuses are separate, and web fetch is not HIPAA eligible.

*Can the website being fetched keep a record of the request?*
It might. Website publishers follow their own policies and might retain request data such as the fetched URLs and request metadata. Web fetch's ZDR eligibility does not change that possibility.

*Which endpoint do these terms describe?*
They apply to `/v1/messages` when the request uses the `web_fetch` tool. That scope holds for both statuses: ZDR eligible and not HIPAA eligible.